Five tools in one Claude marketplace listing share the prefix `mend-custom-sast-protocol-` and differ only in their final word: guide, validate, upload, download or approve. Written in full, the names are `mend-custom-sast-protocol-approve`, `mend-custom-sast-protocol-download`, `mend-custom-sast-protocol-upload`, `mend-custom-sast-protocol-validate` and `mend-custom-sast-protocol-guide`. This group of custom SAST protocol tools is part of Mend AppSec MCP, which makes Mend.io's application security intelligence available in Claude.